A junior developer at a travel agency reruns her onboarding script, and the step that registers the booking bot's identity comes back with HTTP 409. The cause is the `name` field. In the Claude API's beta Create Service Account endpoint, `POST /v1/organizations/service_accounts`, `name` must be unique within the organization, and a duplicate returns 409. Her first run had already created an account under that name.

`name` is the only required body parameter. It is a slug identifier made of lowercase letters, digits and hyphens, from 1 to 255 characters long. A label like "Booking Bot" does not fit that form, while this does:

```json
{"name": "booking-bot-2"}
```

The call needs an OAuth access token with the `org:admin` scope; Admin API keys are not accepted.